**The Xata plugin in the Claude marketplace: a briefing**

Xata is one of the plugins listed in the Claude marketplace on claude.com, at https://claude.com/marketplace/plugins/xata. The listing describes the plugin in one sentence: "Manage Xata projects, Postgres branches, schemas, data, and platform resources through the Xata MCP server." MCP stands for Model Context Protocol.

*Scope.* Five kinds of things fall within what the plugin manages, according to that description:

1. Xata projects
2. Postgres branches
3. Schemas
4. Data
5. Platform resources

*Route.* The description names a single route for all five areas, which is the Xata MCP server. Whether the task concerns a schema or a Postgres branch, the management goes through that server.

*Contents.* Under the heading "What's included", the listing shows one component. It is a connector, it carries the name Xata like the plugin itself, and the host it connects to is api.xata.tech.

*Adding it.* The listing page offers an "Add to Claude" link, which opens in a new tab.